**When Claude Code can't create a doc**

Claude Code can normally turn a session into a spec, runbook, or readout in Claude Docs. Some organizations don't have that option: their members can use Claude Docs through chat and Cowork, but not from Claude Code. Those members should know that Claude Docs falls outside the organization's zero data retention coverage. This situation applies to organizations with zero data retention (ZDR) for Claude Code.